**Pagination fields: `has_more`, `next_page` and `page`**

`has_more` and `next_page` are the response fields that drive pagination in Anthropic's Usage & Cost Admin API, on both `usage_report/messages` and `cost_report`. When `has_more` is true, copy `next_page` into the `page` parameter of the following request. A false `has_more` or an empty `next_page` ends the loop. The Claude Cookbook's Python CSV export examples add an upper bound of `max_pages = 20`. Below, `url` is the endpoint, `headers` carries the Admin API key, and `params` is the query.

```python
page_count = 0
max_pages = 20
next_page = None
while page_count < max_pages:
    current_params = params.copy()
    if next_page:
        current_params["page"] = next_page
    response = requests.get(url, headers=headers, params=current_params, timeout=30).json()
    page_count += 1
    # process response.get("data", []) here
    if not response.get("has_more", False):
        break
    next_page = response.get("next_page")
    if not next_page:
        break
```